With her recipe-scaling assistant written as a file, a developer at a commercial bakery supplier pushes it to the Claude API using the `ant` CLI (1.30.0 or later):

```markdown
---
name: Recipe scaler
model: claude-opus-5-6
---

You convert recipes to bulk batch sizes.
```

```bash
ant apply agents/recipe-scaler.md
```

She approves the plan and now wants to see the agent convert a brioche recipe. Applying the file again is the wrong move, since `ant apply` is the command that creates and updates resources from files.

Running the agent is a separate step: she starts a Claude Managed Agents session for it, from the CLI or an SDK. The same holds after she edits the file and applies an update. The agent's ID, which begins with `agent_`, appears in the apply output beside `created`, and `claude-lock.json` records it together with the organization and workspace where the agent lives.